Customers of a recruiting assistant connect their applicant-tracking system, an MCP server that uses OAuth. To check each new connection, the developer starts a throwaway agent session and watches whether a tool call succeeds. She would prefer a direct check.

Claude Managed Agents has an endpoint for it. The customer's login is stored as an MCP OAuth credential in a vault, the store of secrets that Anthropic manages on a developer's behalf. The McpOauthValidate operation validates that credential:

```
POST /v1/vaults/{vault_id}/credentials/{credential_id}/mcp_oauth_validate
```

It is a `POST` on the credential's path with `mcp_oauth_validate` appended, and it is intended for MCP OAuth credentials. The request needs an API key, an `anthropic-version` header such as `2026-10-21`, and `anthropic-beta: managed-agents-2026-04-01`, since Managed Agents is in beta.